A support team lead has a pile of earlier agent conversations and wonders whether an agent in a brand-new session could know what was said in them. Anthropic's "Agents that remember" workshop at Code with Claude 2026 demonstrates this with Claude Managed Agents.

The workshop runs Dreaming, a batch job that reads an existing memory store and past transcripts, over three seeded historical sessions plus two recent ones, using `claude-opus-4-7` in its CLI example. Dreaming writes a new memory store, and the next session is created with that store attached. The workshop's talking point is that the agent now recalls facts from sessions it never participated in. The reason given is that Dreaming consolidated the historical transcripts into the store the agent is reading from. The workshop sums up the change as "Goldfish → colleague."